Typing "please continue" to an agent whose Claude Managed Agents session is paused at its cap accomplishes nothing, because that `user.message` is rejected with a 400. The event types accepted during the pause do not restart it either. The pause is lifted through the session's settings rather than its event queue, and paused work picks up by itself as soon as the change is accepted. The setting to update is the session's `budget`.